**Resuming a paused Resumable Messages turn**

Resumable Messages (beta, Claude API) continues a paused turn when the application sends the same request again with two additions: the complete blocks from the paused response, placed in an assistant message, and the resumption token, placed in the `resumption` parameter. Incomplete blocks are not sent back. The API replays them itself when the turn resumes.